**Header values in Claude Desktop must be JSON objects**

An observability engineer finds that telemetry from Claude Desktop arrives without its usual labels. Her configuration writes them as one comma-separated line, which worked until October 2026.

Claude Desktop v1.40609.0 (2026-08-27) deprecated two ways of writing four managed configuration keys: `inferenceCustomHeaders`, `otlpHeaders`, `otlpResourceAttributes` and `bootstrapHeaders`. The deprecated forms are a `"Name=value,…"` string and a `["Name: value", …]` list. They were accepted until October 7, 2026, 12:00 PM Pacific Time. After the cut-off, a string or list value is rejected as malformed, and no headers (or resource attributes) are sent.

She replaces the string form:

```json
"otlpResourceAttributes": "team=platform,site=berlin"
```

with a JSON object:

```json
"otlpResourceAttributes": {"team": "platform", "site": "berlin"}
```

The other three keys need the same check.